The admin dashboard of a survey analytics company is supposed to list every batch the company has submitted to Claude, but it shows only the first portion. The C# code reads what one list call returned and stops there.

List methods like this one in the Anthropic C# SDK return paginated results, so one call yields one page. Calling `Paginate()` on that page walks through all results item by item and fetches further pages from the Claude API automatically as they are needed. It returns an `IAsyncEnumerable`, which is consumed with `await foreach`:

```csharp
using System;

var page = await client.Messages.Batches.List(parameters);
await foreach (var item in page.Paginate())
{
    Console.WriteLine(item);
}
```

Here `client` is an `AnthropicClient` and `parameters` holds the list request's options. The dashboard needs no page-tracking logic of its own.